# How to let Claude open Gmail attachments in Claude Desktop on third-party inference

These steps are for administrators who deploy Claude Desktop on third-party inference and already have a `managedMcpServers` entry for Google's Gmail server, which is one of Google's remote MCP servers. After the setup, Claude can open an email's attachments and save them, with a limit of 12 MB per attachment.

1. **Check the app version.** Devices must run Claude Desktop 19.56994.0 or later. In these versions, Claude Desktop adds its own tool, `download_gmail_attachment`, to the managed Gmail server, and Claude calls that tool to open and save attachments.

2. **Enable the Gmail API.** Turn it on in your organization's Google Cloud project. Google's guide to its Workspace MCP servers at https://developers.google.com/workspace/guides/configure-mcp-servers describes how.

3. **Open two hosts on the network.** Devices need outbound HTTPS access to both of these:
   - `gmailmcp.googleapis.com`, the Gmail MCP server's own host
   - `gmail.googleapis.com`, the host where Claude Desktop reads the attachment

4. **Review the tool policy.** The `toolPolicy` setting holds your rules for the server's tools. If yours sets `"*"` to `"blocked"` and then allows tools by name, the allowed names must include `get_message` and also `download_gmail_attachment`. Claude needs both before it can download an attachment under that kind of policy.

To confirm the setup, have a user who has connected the Gmail server ask Claude to open an attachment smaller than 12 MB.